**Briefing for engineering teams: diagrams, docs, code widgets and comments in the Miro connector**

The Miro connector on the claude.com marketplace links Claude to Miro boards. Several of its listed capabilities bear on software work.

**Diagrams from technical inputs.** Under the heading "Visualize complex ideas", the listing says that Claude can convert three kinds of input into diagrams: a prompt, a PR (pull request) or a spec. Four diagram types are named: architecture, sequence-flow, ERD (entity-relationship diagram) and user-journey. The diagrams appear directly on the Miro canvas. Two tools carry the diagram prefix, `diagram_create` and `diagram_get_dsl`.

**Docs.** Three tools deal with docs: `doc_create`, `doc_get` and `doc_update`.

**Code widgets.** Five tools share the code widget prefix:

- `code_widget_create`
- `code_widget_delete`
- `code_widget_get`
- `code_widget_list_items`
- `code_widget_update`

**Review feedback.** Claude can also act on feedback agentically, meaning that it takes actions on the board itself. The listed actions are reading comments, resolving them and replying within the thread. Where a team's discussion is scattered, Claude can convert it into a clear list of action items on the same board.

As an illustration, an engineer could give Claude a spec and ask for a sequence-flow diagram on the canvas. After colleagues comment, the engineer could ask Claude to answer in the threads and collect the discussion into action items.